**Which limit covers everything a theater company runs?**

A regional theater does all its Claude Platform work in the Default Workspace: API calls that draft program notes, plus Managed Agents sessions that research historical costumes. The developer set one dollar cap on that workspace and told the board that total spend could not exceed it.

That promise has a gap. A workspace spend limit is the final backstop on spend across a whole workspace, but on the Default Workspace it can miss some usage, and Managed Agents sessions are one example. The costume research could therefore fall outside the cap.

The organization's spend limit covers that usage, so the developer should set it as well before repeating the promise. A Managed Agents session budget can add a hard dollar stop to an individual session. These limits cap the damage from overspending and do not reduce what each task costs.